The `onboarding` skill of the Claude for Manufacturing plugin gives Claude two cautions for asking a data source's timezone. First, the plant's local zone should be offered as the likely answer but not assumed, because historians and cloud systems are frequently UTC. Second, a zone should not be inferred from a system's default setting. That default is the zone the account was created in, which is not necessarily where the data was recorded.